A nightly PHP job might share its client with the rest of an application yet need more persistence on one Claude API request. The Anthropic PHP SDK allows that without changing the client-wide default, because a retry count can travel with the individual call:

```php
use Anthropic\Messages\Model;
use Anthropic\RequestOptions;

$result = $client->messages->create(
    maxTokens: 1024,
    messages: [['role' => 'user', 'content' => 'Write the nightly summary']],
    model: Model::CLAUDE_OPUS_5_6,
    requestOptions: RequestOptions::with(maxRetries: 5),
);
```

Five retries are requested by building `RequestOptions::with(maxRetries: 5)` and passing it in the `requestOptions:` argument.